A chief revenue officer has decided that the whole sales organization should work with Claude, not just a few curious reps. Her finance counterpart asks how the rollout will be staged and how anyone will know whether it paid off. She needs a plan she can present.

Anthropic published a guide for revenue leaders in this position, called "Building an AI-native revenue organization." It explains how to roll out Claude across a sales organization and includes three things: the setup decisions, a rollout plan in three phases, and a framework for measuring ROI (return on investment). The three-phase plan speaks to the finance question about staging, and the ROI measurement framework speaks to the question of payoff. The setup decisions cover how Claude is set up for the organization.